`claude mcp list` prints the MCP (Model Context Protocol) servers configured for Claude Code with their statuses, and its output also includes warnings about the configuration. One of those warnings flags config values that have hidden leading or trailing whitespace. Such whitespace is a common cause of authentication failures after a token has been pasted in. When a server's failure detail points to a credential or a URL, run the command from your shell and read the warnings:

```bash
claude mcp list
```